Claude Code and similar agentic coding tools, which execute development tasks autonomously, can work for extended periods while maintaining context and building on previous work, Anthropic says. How long depends on task complexity and project requirements. In the FAQ of its article "What are the key benefits of transitioning to agentic coding for software development?", Anthropic cites Rakuten's seven-hour autonomous refactoring session as a demonstration of sustained technical work without human intervention.